# Images and documents by URL on a self-hosted Claude Managed Agents server

An image or document sent to an agent has a source, which says where its content comes from. A `url` source points to a site, a `base64` source carries the encoded content inline, and a `text` source, available for documents, carries the text itself. On a self-hosted Claude Managed Agents server, the `url` source follows rules of its own.

**In user messages.** A `url` source loads when the server calls the Claude API with no model gateway. In any other setup, the model gets only the URL and not the image or document. A `base64` source avoids the problem, as does a `text` source for a document.

**In worker tool results.** Workers can't return images or documents by URL. The server answers a worker's tool result that has a `url` source with a `400` error.

**Which settings govern the load.** When a URL in a message does load, the Claude API is what loads it, and the web and MCP settings on your server don't cover that. The Claude API can load the image or document from any site, even with web tools off. Since a URL can carry data to the site that it names, check the URLs in messages from untrusted sources before you send those messages to a session.

**Blocking URL loading.** An organization admin can turn off images and PDFs by URL in the Claude Console. The change must be made in the organization that the server's Developer API key belongs to, and it applies to every application in that organization, not just to your server.